**Briefing: Gainsight (Staircase AI) in the Claude marketplace**

Gainsight (Staircase AI) is a plugin listed in the Claude marketplace at claude.com/marketplace/plugins/gainsight-staircase-ai. Its tagline reads "Power AI Workflows with Customer Context," and the page carries an "Add to Claude" link.

*What it brings in.* The plugin brings live customer intelligence from Gainsight's Staircase AI into Claude. The name of the plugin reflects that origin, with Gainsight first and Staircase AI in parentheses.

*What the intelligence covers.* The listing explains "customer intelligence" by naming four things that it includes:

- customer sentiment
- risk
- engagement
- insights

*The stated aim.* According to the listing, this information is brought in "so every answer, insight, and recommendation is grounded in real customer context." That wording is the listing's own statement of purpose, and it names three kinds of output: answers, insights and recommendations. Insights therefore appear twice in the description, once among the kinds of intelligence that come from Staircase AI and once among the outputs that are meant to be grounded in customer context.

*Tools.* Two tools are named under the listing's Tools heading. Both identifiers begin with the prefix `staircase_`:

```
staircase_query
staircase_fetch_evidence
```